**Q: I'm fairly new to Claude and made a skill that two coworkers want. How do I send it to them, and could I send it to a whole group later?**

On a Team or Enterprise plan, you share it from your skills list:

1. Go to Customize > Skills and find the skill you created.
2. Click the three-dot menu (...) next to it and select "Share."
3. Choose specific people by entering names or emails, or choose a group.
4. Click "Share."

Group sharing has extra conditions. It's available on Enterprise plans only, the group must be one your organization has already set up, and the "Share with groups" toggle must be on. If "Share" is missing altogether, check with your organization owner, who has to enable a sharing toggle first.